**Q: We're tracking hours saved in our Claude Cowork pilot. Is that the metric that tells us we're ready to expand?**

Hours saved is only part of it. Anthropic's guide "Deploying Claude across your organization" says the signal that a pilot is working isn't just hours saved but champions, the early adopters leading the pilot, starting to write their own skills. A skill here is a workflow captured for reuse, such as call prep that a sales rep used to run by hand, and it becomes an asset the rest of the organization can inherit. The guide recommends tracking how many champion-authored skills exist at the end of the pilot, calling that count the leading indicator for the Scale phase in Months 4-6.